When a Claude marketplace plugin carries the Verified developer tier, it comes from a developer whose identity Anthropic has verified. One plugin with that tier is filed in the "Claude history" category and is credited to GLP Labs. That plugin is Gabbiere, whose tagline promises a description, in plain words, of what the AI is doing under every action.